Inference hooks and the Compliance API are two Claude features built for the same audience: security, legal, and compliance teams at Claude Enterprise organizations. Inference hooks send governed requests (the inference requests behind a user's conversation or session) to an AI security server, an HTTPS service that the organization or its security vendor operates, and wait for an allow or deny verdict. The Compliance API lets those teams retrieve records such as activity and chats for audit and export. The audience is shared, while the timing and the job of each feature differ.